`Unable to resize image` is the opening phrase of a group of Claude Code errors about attached images. Claude Code ordinarily downscales a large image on its own before passing it to the Claude API, and this error reports that the step failed: the image could not be decoded, or could not be resized to fit the API limits. The rest of the message gives the specific reason. The pixel limit it quotes is not fixed, so one message may say `2000x2000px` while another says `2576x2576px`.